Halfway through an afternoon of tidying workspaces, a script at a farm equipment rental service starts failing with 401 responses. It worked earlier, using a token taken from an `ant` CLI login under a profile named `admin`.

Interactive `org:admin` OAuth tokens for Claude Platform's Admin API are short-lived. The fix for a 401 is to export a new one. The SDKs and the CLI read the token from `ANTHROPIC_AUTH_TOKEN`:

```bash
unset ANTHROPIC_BASE_URL
export ANTHROPIC_AUTH_TOKEN=$(ant auth print-credentials --profile admin --access-token)
```

The `unset` comes first for a reason. If `ANTHROPIC_BASE_URL` names a proxy or gateway, that proxy or gateway receives the admin token. Keep `ANTHROPIC_API_KEY` unset in the same shell as well, because the SDK and the CLI use the API key when both variables are set.